**Third-party visuals and shared context between Excel and PowerPoint**

Claude can carry context between apps such as Excel and PowerPoint when the admin setting "Let Claude work across apps" allows it. Showing maps, images, and other visuals supplied by third-party services depends on a different setting, "Interactive content". A call to `GET /v1/compliance/organizations/{organization_id}/settings` in the Claude Compliance API reveals both states, with cross-app context under `work_across_apps_enabled` and third-party visuals under `third_party_interactive_content_enabled`.